For content saved to claude.ai projects, Inference hooks file checks (beta for Claude Enterprise; the AI security server allows or denies uploads) draw these lines:

- **Covered:** project documents that a member saves.
- **Covered:** project documents written by Claude Code or Cowork on a member's computer while signed in with the member's account.
- **Covered:** files, such as a spreadsheet, that Claude saves to a project from the environment where it runs code.
- **Not included:** project documents that Claude writes in that environment.

The new version of projects isn't checked, or isn't always checked.